Seat upgrade proration on a monthly Claude Team plan works as in this example. On January 15, with 16 days remaining in January, an organization upgrades five Standard seats to Premium seats. The cost is ($100 × 5 seats × 16 days) ÷ 31 days = $258.06, and the payment method is charged that amount on January 15. The example excludes taxes and uses monthly prices that are subject to change.